# From an unchecked Tier 2 to a Tier 3 wrapper: the sequence

This walkthrough follows the access ladder of the Claude for Manufacturing plugin's custom-connector skill for a cloud ERP that has no vendor-published MCP server, so Tier 1 of the seven tiers is already excluded.

**First, the community search (Tier 2).** The skill makes the search Claude's job and not the customer's. Public MCP registries and the vendor's community are queried with whatever tools the session provides, and results are labelled community and unverified. In this walkthrough the session has no search tool. The instruction for that case is to report Tier 2 as not checked, state the missing tool as the reason, and carry on to the next rung within the same turn.

**Second, three checks before committing to Tier 3.** Tier 3 is a custom MCP wrapper over a documented API, the usual outcome for modern cloud ERP and quality management systems.

1. Confirm that API access is part of the customer's license tier. Some ERP vendors bill it separately. Learning this late costs a week, and it is the tier's most common surprise.
2. Compare rate limits with the volume of data the skills need.
3. Examine the auth model and token lifetime. If a token lapses every 90 days, the customer must know how it gets renewed.

**Third, the design.** The wrapper stays thin. It covers the entities the plugin's skills use and leaves the rest of the API alone.

**Afterwards, maintenance.** Landing on Tier 3 means maintaining an integration from then on. Vendors change API versions without warning, and the wrapper's surface has to be re-tested against those changes. The ladder's warning is that "an afternoon" turns into "a week" if the scope is allowed to widen.